Multiagent orchestration, the coordination of multiple agents in one Claude Managed Agents session, has beta status and uses the beta header `managed-agents-2026-04-01`. It is offered in beta on the Claude API, Amazon Bedrock, Claude Platform on AWS and Claude Models on Google Cloud (Anthropic managed), though Bedrock takes only the `coordinator` type and has no advisor models. The feature is not eligible for Zero Data Retention (ZDR), apart from self-hosted Managed Agents under Legacy ZDR. Sessions are stateful resources whose transcripts persist until you delete them.